**Working through a reviewer's comments with visible edits**

An editor has returned Hamid's grant application with thirty margin comments. Hamid, a museum curator, has been pasting paragraphs into a chat tool and pasting rewrites back into Word, which leaves his co-author unsure what was altered.

Claude for Word handles this inside the document. It belongs to Claude for M365, the set of Claude-powered add-ins for Microsoft 365 apps. Claude for Word can draft, redline, and review documents, and it works with tracked changes and comment-driven editing. Redlining means marking up proposed revisions in the text, and comment-driven editing means that comments steer the edits. With the application open in Word, Hamid can ask Claude to revise passages according to the editor's comments using tracked changes, so his co-author sees each revision. He can also ask Claude to draft a missing section or review the whole text.